Late on Friday, an infrastructure engineer named Hana got a service stable again with a temporary patch, and the alerts stopped. She wonders whether it needs a mention in the handoff now that nothing looks broken. Under the `oncall-handoff` report template in Anthropic's claude-tag-oncall plugin, it does: a workaround holding the system together counts as an open item. Its entry must say what removes the workaround and when. Like every line in the Open items section, it names the item, gives the next step as an imperative, names the responsible person or team in plain text, and links the Slack thread where it was handled, plus the incident channel when one exists. Hana's patch goes on that list with its removal step and timing.